**Q: No Fusion here. I believe I can still use trade-study-report if I write the variant list myself. True?**

True. In the Claude for Manufacturing plugin, the `design-space-explore` skill needs Autodesk Fusion desktop with the document open, and it cannot generate CAD variants without it. The `trade-study-report` skill is unaffected by that. It consumes a variant manifest, a record with one row per design variant, and under its own contract an engineer can hand-author that manifest with no CAD backend at all. The manifest's shape is defined in `shared/contracts/variant-manifest.md`. Lacking Fusion removes automated variant generation, while the trade study can still run from a manifest the engineer writes.